Arjun started an isolated Claude Code session with `claude --worktree feature-auth` and asked Claude to run his backend service. It wouldn't start: the dependencies weren't installed, and his `.env` file was missing. He began copying the file over by hand each time.

Both symptoms are expected. The session runs in a git worktree, a separate working directory with its own files and branch, and a worktree is a fresh checkout. Its development environment has to be initialized. Arjun can ask Claude to install the dependencies, or he can run the project's setup himself in the worktree's directory under `.claude/worktrees/`.

The manual copying has a built-in replacement. A `.worktreeinclude` file makes Claude Code carry gitignored files such as `.env` into every new worktree automatically.